`otlpHeadersHelper` ("OTLP headers helper script", since 1.30096.1) in Claude Desktop on 3P (third-party deployments) is the full path to a script. The app runs it with no arguments, and it prints OpenTelemetry collector headers as JSON:

```json
{"Authorization": "Bearer …"}
```

These headers take priority over `otlpHeaders` and `otlpAuthMode`. A value delivered by a bootstrap server applies only after the user approves it, unless machine-scoped device management set that server's address; `trustBootstrapDelivery` overrides that default. No approval is needed for a value from an MDM profile, the local configuration file or the Enterprise Admin Console.